**Turning responses into scores**

Once Claude has answered every test question, those answers still need an objective rating. Each question is paired with its answer, and the pair goes to a component that assesses response quality and returns a number, typically between 1 and 10. That component is called a grader, and feeding responses through it is the fourth step of the prompt eval workflow in the Claude Academy course on Claude with Amazon Bedrock.